**Telling automatic workspace additions from other additions**

Signing in to Claude Code can add a person to a workspace automatically, and the Claude Compliance API marks those cases. The mark is the value `claude_code_sign_in` in an optional `source` field, which other additions leave out. It appears on activities of type `platform_workspace_member_added`:

```
GET /v1/compliance/activities?activity_types[]=platform_workspace_member_added
```

In each result, `workspace_id` says which workspace gained a member and `user_id` gives that member's tagged ID.